A developer improving a podcast show-notes writer wants a table with one row per test episode and each prompt variant's score side by side. He starts writing his own scoring pass over the raw results, then notices that the locked-down laptop he sometimes uses has no JavaScript runtime.

In a Claude hillclimb, a custom results page takes its per-case scores from `trajectory/scores.tsv`. The report builder, the tool that produces `report.html`, writes that file, which is why the builder runs before the custom page is generated. On his main machine he runs the builder and reads the file. The laptop is the one exception: with no `node` or `bun` to run the builder, the scores are computed from `results.jsonl`, in the same way the builder computes them. Either route is meant to keep the table in agreement with `report.html`.